Priya maintains a monorepo with `api`, `web` and `shared` packages. She has spent a week tuning Claude Code: each package has its own CLAUDE.md instruction file, `Read` deny rules keep Claude out of `dist/` and `build/`, and `worktree.sparsePaths` limits what a worktree checks out. Single-package tasks go well. Then she renames a field used by all three packages, works through it piecemeal, and finds that the edits don't agree.

More settings aren't the whole answer. That configuration controls what Claude sees. When one change touches several packages, the result also depends on how the task is scoped and sequenced. Priya can hand Claude Code the entire change in one session so its decisions stay consistent, and she can start in plan mode, where Claude writes a plan to a file before editing.